General legal inquiries, analysis over Vault projects, and research questions are the three areas that Claude users can cover with one integration in the Claude marketplace. Research carries a condition, since it applies only to select knowledge sources. The component behind all three is the Harvey MCP server, whose stated purpose is to bring Harvey's legal intelligence into Claude.